The customer-research skill, part of Anthropic's customer-support plugin, instructs Claude to clarify what it is actually trying to find before any searching starts. Claude is to ask whether the question is factual and has a definitive answer, whether it is contextual and needs multiple perspectives, or whether it is exploratory, with a scope that is still being defined. A further check concerns the audience for the answer, which may be the internal team, the customer or leadership.